The workflow of Decision Tree Navigation, Skill 5 of the scientific-problem-selection skill in Anthropic's bio-research plugin, runs in three phases. Phase 1, "Map Your Decision Tree", lays out the project's paths and branch points. Phase 2, "Establish Your Rhythm", sets a schedule for switching between levels of work, from daily execution up to higher-level review. Phase 3, "Decision Points", covers what to do at each major branch point.